**Q: Could someone show me what a successful response looks like when listing a Claude Tag Bundle's repositories? I want a fixture for my tests.**

Here is an example body for a 200 response from Get Bundle Repositories, the beta Claude API endpoint `GET /v1/organizations/claude_tag/bundles/{bundle_id}/repositories`:

```json
{
  "bundle_id": "capp_011CZkZjLP1cWxj5EtMmdgbq",
  "read_only_repositories": [
    "acme/docs"
  ],
  "repositories": [
    "acme/api",
    "acme-labs/*"
  ],
  "type": "bundle_repositories"
}
```

In this example the Bundle `capp_011CZkZjLP1cWxj5EtMmdgbq` gives Claude read-only access to `acme/docs`. It gives write access to `acme/api` and to every repository that Claude's GitHub App reaches in the `acme-labs` GitHub organization, which is what `acme-labs/*` means. The `type` field is always `"bundle_repositories"`.